**Q: If PayPal or Stripe already sends my contractor a tax form, Claude just drops them from my 1099-NEC prep, right?**

No, that decision belongs to your accountant. The connector query guide for the tax-season-organizer skill, in Anthropic's Small Business plugin, says PayPal issues its own 1099-K to any recipient who receives USD 600 or more in goods and services payments. It says Stripe likewise issues 1099-Ks to contractors above the threshold.

The skill has Claude flag this in its output and defer. The accountant determines whether the business must also issue a 1099-NEC or can rely on the payment processor's 1099-K. The plugin itself states that it does not provide tax advice and that outputs should be reviewed by you and, where appropriate, a qualified professional.